**Document and documentation tools in the Linear connector for Claude**

The Linear connector for Claude provides two document tools, `get_document` and `list_documents`, together with a separate tool called `search_documentation` for searching documentation. All three appear in the connector's tool list in the Claude marketplace on claude.com, where the connector is presented as a way to manage issues, projects and team workflows in Linear with natural language.